When Claude in Amazon Bedrock became open to all Bedrock customers on April 16, 2026, it offered two models on a self-serve basis: Claude Opus 4.7 and Claude Haiku 4.5. Customers could get them from the Bedrock console and call them through the Messages API endpoint at `/anthropic/v1/messages`. Availability at that date covered 27 AWS regions, with both global endpoints and regional endpoints.